**End-to-end verification in the multisession pattern**

End-to-end verification is the condition for marking a feature complete in the multisession software development pattern, which uses the Claude API's memory tool to carry project state between agent sessions. Having written the code does not meet the condition, because the feature must be confirmed to work. The agent also takes on a single feature at a time. Together these rules form the pattern's key principle, and they keep the progress log, the memory file of done and upcoming work, accurate across sessions.